An SDK for the Model Context Protocol (MCP) might raise its own timeout on a request and present it in a JSON-RPC-shaped structure. The peer did not send that failure, so the implementation should make sure nobody can confuse it with an error that came from the other side. No standard number exists for it in specification 2026-07-28, which leaves purely local errors without assigned codes, though a future version may define some for common local conditions.